`aws-external-anthropic:RotateWebhookSecret` starts with a verb that the `Create*`, `Update*` and `Delete*` wildcards do not match. On Claude Platform on AWS, an AWS IAM policy denying those three patterns still lets a webhook's signing secret be rotated. Stopping every write route under `/v1/webhooks` takes a deny on these four actions:

```text
aws-external-anthropic:CreateWebhook
aws-external-anthropic:UpdateWebhook
aws-external-anthropic:DeleteWebhook
aws-external-anthropic:RotateWebhookSecret
```